**Why one key press doesn't confirm an approval card**

Pressing a key once and seeing the button on an approval card gain focus, with nothing confirmed, is expected in Claude Desktop when focus started somewhere outside that card. Wait a moment and press that key a second time, and the choice is confirmed. This two-press behavior was a change to approval shortcuts in Claude Desktop v6.6395.0, dated 2026-11-17.